**Recipe: one Linear agent, many sessions, in Claude Managed Agents**

*Goal:* define an agent once, let it work in Linear, and supply credentials separately for each session.

*Ingredient 1: the server.* Third-party services such as Asana, GitHub and Linear expose standardized capabilities through MCP (Model Context Protocol) servers. At agent creation, declare the server in `mcp_servers` and grant its tools with an `mcp_toolset` entry:

```json
{
  "mcp_servers": [
    { "type": "url", "name": "linear", "url": "https://mcp.linear.app/mcp" }
  ],
  "tools": [
    { "type": "mcp_toolset", "mcp_server_name": "linear" }
  ]
}
```

No token appears here, and none can: `mcp_servers` has no auth field, only `type`, `name` and `url`. That keeps the definition free of secrets, so it can be reused.

*Ingredient 2: the vault.* A vault stores the OAuth credentials. Every credential in it belongs to a single MCP server URL, here `https://mcp.linear.app/mcp`, and Anthropic uses the URL to match it to the declared server.

*Method.* Name the vault when you create each session:

```json
{
  "agent": "agent_abc123",
  "environment_id": "env_abc123",
  "vault_ids": ["vlt_abc123"]
}
```

*Adjusting later.* Choose the vault before the session exists, since `vault_ids` is create-only. Servers and tools are more flexible. While a session is `idle`, `sessions.update()` can replace `agent.mcp_servers` and `agent.tools`. That override is local to the session. The agent object does not change, so the shared definition stays as you wrote it.